An infrastructure engineer is asked to let colleagues launch AI agent sessions on the company's own servers, with security approval and the proper tools attached. DoorDash built an internal platform called Flex for this purpose. Co-founder and CTO Andy Fang described it in an Office Hours conversation with Boris Cherny, creator of Claude Code at Anthropic, as an infrastructure investment. Flex provides VMs (virtual machines) in the DoorDash cloud where people can spin up Claude sessions that are "blessed by security" and have access to the right type of tools, so sessions can be fired off in the cloud. Fang confirmed that DoorDash built it using the Claude Agent SDK and Claude models, and said those frameworks were very helpful. DoorDash's AI code review agent is also powered on top of Flex.